**I'm new to ThoughtSpot and my questions are pretty broad, not really about the API or about embedding. Which part of the Spottercode plugin is meant for that sort of general lookup?**

The one to look at is `get-developer-docs-reference`. In the ThoughtSpot Spottercode plugin, which is listed in the Claude marketplace, this item gives guidance for searching general ThoughtSpot developer documentation. Its two companions are narrower: `get-rest-api-reference` is for working with the ThoughtSpot REST API v2, and `get-visual-embed-sdk-reference` is for embedding ThoughtSpot content in web applications with the Visual Embed SDK. General developer documentation is the stated subject of `get-developer-docs-reference`.